Results keep landing in a separate work folder, and a plant geneticist keeps moving them by hand into project directories across his Linux server. He connected that server to Claude Science with remote control, the one-command HTTPS connection, where by default Claude reads data folders without changing them.

He can ask Claude to change or save files in a folder, then accept when Claude offers to change **File access** from **Read-only** to **Read and write**. This applies to every chat on that machine, and Claude can then change files in most of his folders without asking again.

The risks are real: code can change and delete files with no undo, or leave a file that later runs as him, outside the sandbox that normally limits it. To turn this off, he asks Claude to set **File access** to **Read-only**. Code that's already running can change files until it stops.